Marta runs a cluster of Linux build servers with no outbound internet access and home directories mounted `noexec`. Her developers want to work on those servers from Claude Desktop, and she assumes she must open the firewall to put Claude's programs there.

She doesn't. For an SSH remote session, Claude Desktop runs a remote server and Claude Code on the host, and Marta can preinstall both on Linux hosts. She downloads them on a separate Linux machine that has `curl`, `gpg`, `zstd` and `jq` and can reach `downloads.claude.ai`, checks them there, and copies them over. The SSH hosts don't need to reach that address.

With the `sshHostProgramsPreinstalled` key set to `true`, Claude Desktop uploads neither program and runs both from `/usr/libexec/claude-desktop-ssh`. The key requires Claude Desktop 6.6395.0 or later (6.6395.1 or later on a Mac).